**What the seccomp filter in Anthropic Sandbox Runtime blocks on Linux**

Anthropic Sandbox Runtime (srt) enforces filesystem and network restrictions on arbitrary processes at the operating system level, without a container. On Linux it adds a layer aimed at Unix domain sockets, which processes on one machine use for local inter-process communication (IPC). This layer is a seccomp BPF (Berkeley Packet Filter) program that works at the syscall level. Unless Unix sockets are explicitly allowed, it intercepts the `socket()` syscall and answers any attempt to create an `AF_UNIX` socket with `EPERM`, so sandboxed code cannot make new Unix domain sockets.

A rule on `socket()` alone would leave a gap. On Linux 5.19 and later, the `IORING_OP_SOCKET` operation would bypass it. The filter therefore also blocks three more syscalls: `io_uring_setup`, `io_uring_enter` and `io_uring_register`.

The filter governs creation, and that sets its limit. A Unix socket file descriptor inherited from a parent process, or one passed in via `SCM_RIGHTS`, can still be used, because operations on such descriptors are not prevented. According to the srt README, blocking socket creation is sufficient to prevent unauthorized IPC in most sandboxing scenarios.

Delivery is through a static binary named `apply-seccomp`, which the package ships for x64 and arm64 with the BPF filter compiled in. The filter is specific to a processor architecture, so srt detects the system's architecture automatically and picks the matching binary. It is independent of the C library, however, and the same binary works on systems that use glibc and on systems that use musl.